The Etherscan connector for Claude includes tools for logs, blocks, gas and chains. With `get_logs`, Claude queries event logs by address and topics over a block range. `get_block_by_timestamp` resolves a block from a timestamp, `get_gas_oracle` reads live gas-oracle prices, and `get_supported_chains` lists every chain that the connector supports, a set its listing puts at 60+ EVM chains.